**Q: How many trigger scenarios per agent? I have seven drafted.**

Seven is over the limit set by the triggering guide in the agent-development skill of Anthropic's plugin-dev plugin for Claude Code. For the "When to invoke" list in an agent body, the maximum is 5, because more than that "bloats the body without adding routing signal." The minimum is 2, usually one explicit scenario (the user asks directly) plus one proactive scenario (the assistant invokes the agent unasked, after relevant work). The recommended count is 3-4: explicit, proactive, and one implicit or edge case. If some of your seven differ only in the user's literal phrase, the guide says to collapse them into one.